# How to preview a server that you started yourself in Claude Desktop

The Code tab of Claude Desktop can start a dev server from the command in `.claude/launch.json`, and it can also attach to one that is already running. These steps set up the second arrangement.

**1. Start the server your usual way.** Note the address it serves.

**2. Write an entry with a `url` and no command.** Leave out `runtimeExecutable` and `program`, the two fields that launch a process:

```json
{
  "version": "0.0.1",
  "configurations": [
    {
      "name": "my-app",
      "url": "https://app.localhost:3000"
    }
  ]
}
```

With this entry, Claude attaches the preview to the running server instead of starting a new one.

**3. Open the preview.** The address above is a `*.localhost` subdomain, so it counts as localhost along with `localhost`, `127.0.0.1` and `::1`, and it opens directly.

**4. Ask for the page you want.** A localhost `url` is limited to the server's origin and can't hold a path or query. To view a settings screen, for instance, let the preview open first and then tell Claude to navigate to that page.

**When the address isn't localhost.** The rules change in two ways. The `url` may include a path, as in `https://staging.example.com/settings`. It is also subject to site approval, the same check that applies to a new site Claude opens in the preview. If your organization has policies restricting external sites in the preview, listing an address in `.claude/launch.json` does not bypass them.